`allowedEgressHosts`, the egress allowlist of Claude Desktop on third-party (3P), works as a set of allow rules for Web Fetch in Code sessions. Every listed host turns into a Claude Code `WebFetch` allow rule, except a host whose entry is for Web Fetch alone. The key is not a block on other hosts: Claude Code can still fetch from a host that isn't listed. In Auto mode, the default for new Code sessions, and in bypass permissions mode, the user gets no prompt before such a fetch.